"Where do our prompts actually get processed?" a product manager asks about a ferry-timetable assistant that is moving to Claude Sonnet 5.6 on Microsoft Foundry. The developer searches the request code and finds only the model ID, `claude-sonnet-5-6`.

The answer is set at deployment. On Microsoft Foundry, the developer deploys Claude Sonnet 5.6 with **Custom settings** and picks a hosting option, and that option determines where prompts are processed.

**Hosted on Azure** is the default choice, and it has two limits. Some features aren't supported with it, and it isn't available to every Azure subscription. Before accepting it, the developer compares the assistant's features with what this option supports and confirms that the company's subscription can use it.